**Egress rules for internal address ranges and DNS**

Egress rules are network restrictions on what a container can connect to. For the container hosting the browser behind Anthropic's browser toolset (beta in the Python and TypeScript SDKs), they should block link-local and private address ranges, and do so for IPv6 as well as IPv4. The cloud metadata address `169.254.169.254` falls within the ranges to block. DNS gets a rule of its own: allow it to the container's resolver and to nothing else.